Losing a stream partway does not always mean re-uploading the whole conversation. With Claude message threads (a Messages API beta, header `message-threads-2026-08-12`, where later requests send only new messages), the first move after a continue stream ends without `message_stop` is to repeat the same request, with the same `previous_message_id` and the same messages. The full conversation is needed if that second attempt is rejected with one of two 400 codes. In that case, start over with a new create request holding everything so far. The two codes are `thread_already_continued` and `thread_continue_in_flight`.